A hobbyist game maker wants the innkeeper in his Python text adventure to greet players with fresh lines. He has run `pip install anthropic` and set `ANTHROPIC_API_KEY` in his environment, yet he has not managed to send anything to Claude or see an answer.

The Anthropic SDK for Python, which gives Python 3.10+ applications access to the Claude API, sends a message with `client.messages.create()`. He passes three arguments, `max_tokens`, `messages` and `model`, and reads the reply from `message.content`:

```python
from anthropic import Anthropic

client = Anthropic()

message = client.messages.create(
    max_tokens=1024,
    messages=[
        {
            "role": "user",
            "content": "Hello, Claude",
        }
    ],
    model="claude-opus-5-6",
)
print(message.content)
```

This request goes to the model `claude-opus-5-6` with `max_tokens` set to 1024. Once the greeting prints a reply, he can swap `"Hello, Claude"` for his innkeeper prompt.